**What credential do the Claude Enterprise project tag endpoints take? I figured I'd start with read access and widen it once testing is done.**

They take an Enterprise Admin API key. Your primary owner creates it in claude.ai, and it must be created in the organization that holds the projects you want to tag.

Widening it afterward won't work, because a scope (a permission granted to the key) can't be added to an Admin API key once it exists. Decide up front what your integration will do and request every scope then. For the project tags beta, `read:project_tags` covers `GET` requests and `write:project_tags` covers `POST` requests, so a key that will eventually set tags needs the write scope from the start.